**Before I try it, I'd love to know what the finished output of `/review-fi-portfolio` looks like. What's in it, and what comes first?**

Portfolio summary metrics come first. The `/review-fi-portfolio` command in the LSEG Financial Analytics Plugin, which lives in Anthropic's anthropics/financial-services repository, tells Claude to lead with those metrics and then cover composition, cashflows and risk analysis in sections. In all, the report presents five things: the portfolio summary metrics, composition breakdowns, the cashflow waterfall (projected cashflows aggregated by quarter), a scenario P&L (profit and loss) table with risk contributors, and curve exposure. Putting this report together is the seventh and last step of the command's workflow.